**New here. I tried adding "growth" as a value under one of our tag keys and got `tag_key_not_list`. How do I use that value, then?**

Set it directly on the project. Claude's project tags (beta) have two kinds of tag key: some take only values on their list, and others take any value. The `400` error `tag_key_not_list` from the Admin API tells you that this key is the second kind. You can't add values to such a key, and you can't list its values either; both attempts fail with this code. Nothing has to be registered first, so skip the add step and tag the project with "growth". The value still has to follow the rules for values, or you get `invalid_tag_value`.